An IT developer at an architecture firm is asked to let staff open their scheduled calls from the firm's own desktop app. He is unsure which jobs belong on the server and which belong on the desktop.

The Zoom plugin in Anthropic's knowledge-work-plugins repository outlines this design in its Meeting SDK Electron skill, under the name "desktop internal meeting client". The flow has four parts:

1. The user signs in to the developer's app.
2. The backend mints the SDK JWT, the JSON Web Token used with Zoom's Meeting SDK.
3. The Electron app embeds join and start for scheduled meetings.
4. Controllers handle mute, video, chat and share.

That settles his question. Creating the token is the backend's job, while the Electron desktop app holds the join and start actions and uses controllers for in-meeting functions such as muting and chat.